**Two needs that call for the CLI**

Gabriel, a data analyst, usually stresses his team's Model Context Protocol (MCP) server through an open mcpdo connection. This week he wants a record of each individual call for his own charts, and he also wants the traffic generated by several processes.

Both needs are covered by MCP Inspector load testing, but only in the CLI. `--output` is the flag for saving every call, and `--load-workers` is the flag for multiple generator processes. Neither is available from mcpdo.

Gabriel therefore moves the run to `mcp-inspector --cli <server> --method tools/call --load`, which connects, runs and disconnects, and adds the two flags there. His other settings keep their meaning, since one engine sits behind the CLI, mcpdo and the web client. He should not confuse `--output` with `--output-format`, which the CLI rejects alongside `--load`.